**Do I need a web framework to stand up an Inference hooks server in Python?**

Python's `http.server` is enough for a first version. This AI security server for Inference hooks (Claude Enterprise only) allows every request:

```python
from http.server import BaseHTTPRequestHandler, ThreadingHTTPServer


class VerdictHandler(BaseHTTPRequestHandler):
    protocol_version = "HTTP/1.1"

    def do_POST(self):
        self.rfile.read(int(self.headers.get("Content-Length", 0)))
        verdict = b'{"action": "allow"}'
        self.send_response(200)
        self.send_header("Content-Type", "application/json")
        self.send_header("Content-Length", str(len(verdict)))
        self.end_headers()
        self.wfile.write(verdict)


ThreadingHTTPServer(("", 8000), VerdictHandler).serve_forever()
```

Setting `protocol_version = "HTTP/1.1"` keeps the connection open between verdicts, and the `read` call drains the transcript. Two gaps remain. The code never verifies signatures, so add that before enforcing. It also has to be reachable at a public `https://` URL, for example behind a TLS-terminating reverse proxy on a host you control. A reverse-tunnel service won't do.